What the permission to improve Claude means for spoken prompts

Allowing Anthropic to use chats or coding sessions to improve Claude also reaches prompts that were spoken rather than typed. When a user of a consumer product such as Claude Free, Pro or Max has given that permission, Anthropic may use the text transcribed from their speech, following the user's privacy settings. The permission concerns text, since Anthropic does not train models on the user's voice. Such text comes from dictation on the Claude mobile apps.